Per-SDK maintainers of the official Model Context Protocol (MCP) SDKs are responsible for the day-to-day maintenance of their own SDK: issue triage, pull request review, and releases. They also decide versioning and API design for that SDK autonomously. These tasks sit outside the scope of the MCP SDK Working Group. The maintainers are listed in MAINTAINERS.md in the modelcontextprotocol/modelcontextprotocol repository on GitHub.